# Prompt Review: A Weekly-Planning Request to Claude

A colleague who uses the Claude app with the Microsoft 365 connector submitted this prompt for review:

```
Sort out my week and answer my emails.
```

**Comment 1: three basics are missing.** A planning request should give Claude the dates to analyze, where to search, and the format of the output document. This one supplies none of them.

**Comment 2: ask for the calendar analysis you want.** Searching the connected Microsoft 365 tools simultaneously, Claude can identify meetings that need prep or involve decisions, overbooked stretches, real focus time, scheduling problems to fix, and how the schedule relates to your communications.

**Comment 3: "answer my emails" is underspecified.** Claude drafts replies to urgent emails from the thread and relevant documents, and you copy those drafts into your inbox. After the triage, state which emails to respond to and what each response should accomplish.

Revised opening prompt:

```
Help me plan my upcoming week: October 21-25. Using my M365 connector,
look at my Outlook calendar and inbox. Show me where I'm overbooked and
where I have real focus time. Create an overview document of my must-dos
and email triage.
```

Revised follow-up:

```
Reply to Finance (confirm I'll send the Q3 budget variance data by end
of day Tuesday, apologize for delay).
```

**Comment 4: save it once it works.** A refined workflow can become a Skill, which teaches Claude to do a task your way: the right sources, information, styling and format. Claude can then complete the task automatically in any chat.